Someone in India who wants to look up an electricity, water, piped gas, mobile postpaid or broadband bill from inside a Claude conversation can use a marketplace plugin made for that job. The checking happens right in the chat. That plugin is MyBills AI, and a person looking for it in the Claude marketplace will find its listing headed with the spelling "MyBiils AI".